**We're piloting an OAuth app that isn't live yet. Our test customer spent $50 and now everything fails with a 402. Can they bump the cap so we can keep going this week?**

Not beyond that amount. In Claude Platform linked billing (beta), a customer's spend cap for your app can't exceed $50 USD as long as the app isn't live. When the Claude API refuses requests with `402 linked_organization_spend_limit_reached` at $50 USD, the refusal continues until the next month starts, measured in UTC. Resending the same request doesn't help while that cause lasts.